Priyanka maintains the back end for a chain of tutoring centers and wants a script on her server to talk to Zoom. She installed the partner-built Zoom plugin for Claude, found in the GitHub repository anthropics/knowledge-work-plugins, and opened `skills/oauth/examples/s2s-oauth-basic.md` hoping to copy a working snippet.

That file, titled "S2s Oauth Basic" (S2S is short for server-to-server), has no code in it. It is a pointer that sends readers elsewhere for implementation details. The first place it names is `../concepts/oauth-flows.md`, which is the `concepts/oauth-flows.md` file inside the same oauth skill. The second is a list of Zoom's official sample repositories on GitHub:

- https://github.com/zoom/oauth-sample-app
- https://github.com/zoom/server-to-server-oauth-token
- https://github.com/zoom/server-to-server-oauth-starter-api
- https://github.com/zoom/user-level-oauth-starter

Priyanka's next step is to read the flows file and then open those four samples to see how the implementation is done.